A systems administrator at a car dealership looks after the line that the service desk staff share. He wants to read the rules that apply to that group, and later to add, change or remove one individual setting within them.

The Zoom Phone API separates a shared line group's policy from its policy settings. The Phone reference in the partner-built Zoom plugin (anthropics/knowledge-work-plugins) lists two operations for the policy and three for the settings:

```
GET    /phone/shared_line_groups/{sharedLineGroupId}/policies    getSharedLineGroupPolicy
PATCH  /phone/shared_line_groups/{sharedLineGroupId}/policies    updateSharedLineGroupPolicy
POST   /phone/shared_line_groups/{slgId}/policies/{policyType}   addSLGPolicySubSetting
PATCH  /phone/shared_line_groups/{slgId}/policies/{policyType}   updateSLGPolicySubSetting
DELETE /phone/shared_line_groups/{slgId}/policies/{policyType}   removeSLGPolicySubSetting
```

The policy is read with GET and updated with PATCH on the path ending in `/policies`. A policy setting is added with POST, updated with PATCH and deleted with DELETE on the longer path ending in `{policyType}`, where the group's parameter is named `slgId` instead of `sharedLineGroupId`.